**Shortest and longest lifetime for an uploaded Claude file (Java)?**

*I'd like some uploads to expire after ten minutes and others after a year. Is either possible?*

Neither value fits the range. With the Claude Files API in the Anthropic Java SDK, you set expiry through the upload parameter `expiresInSeconds`, which takes a whole number of seconds. The minimum is 3,600 (1 hour) and the maximum is 7,776,000 (90 days), so ten minutes is too short and a year is too long. The clock starts at the upload. For example, `.expiresInSeconds(86400L)` on `FileUploadParams.builder()` makes the file expire one day after it was uploaded. Use `client.files()` with no beta header on Java SDK 2.56.0 or later.